**C2SP signed note as the transparency log's checkpoint format**

C2SP signed note is the format in which the Access Transparency transparency log (beta, Compliance API) delivers a checkpoint, as `text/plain`. The body lines give the origin (the log's fixed name), the decimal tree size and the base64 root hash. A blank line follows, then one signature line per signing key. Each of those opens with an em dash (U+2014), names the origin and closes with base64. This illustration shows a single signature:

```text
axt.anthropic.com/25f6429a-3293-49bf-afed-cb312911554b
1207
C6C4HzGRqDNlbu54LWCvpDX0NcB5DRTmLcjM4u5vWUI=

— axt.anthropic.com/25f6429a-3293-49bf-afed-cb312911554b q83vATBFAiEAvL8m…(base64)…
```